**Two of us are arguing over where to set the timeout for our Claude agent, and we each have a gut number. How would you settle it?**

Settle it with your recorded tasks. For each candidate timeout, first count how many recorded tasks it would have ended, then count how many of those were answered right. Those are the correct answers that the limit would have taken away. Place the limit above what healthy tasks need, so that it catches only the unhealthy ones. Then check your eval, because pressure to finish can cost quality and a stop that fires costs an answer. The method is the same for any limit on a Claude API task, whether it counts tokens (`max_tokens` or a task budget), calls or seconds.